A dental practice owner asks Claude for a posting for a hygienist but says nothing about pay or which credentials she requires. She is busy and half expects Claude to fill in typical values.

The job-post-builder skill in Anthropic's Small Business plugin rules that out. Its role intake, the Phase 1 step that gathers details about a role before research or writing, states in bold: "Never guess at a field to avoid asking." The reason given is that a wrong assumption about compensation or credentials costs more than a question.

So the skill directs Claude to ask her. It also tells Claude to put whatever is genuinely missing into one grouped message, so her questions about the salary band and required credentials arrive together. The plugin does not provide legal or HR advice, and she should review its outputs before use.